"The agent says the grant proposal is finished, but no file ever arrived," reports a staffer at a community theater. The developer recently moved the agent's tools to a self-hosted environment in Claude Managed Agents (beta), and assumed that finished files would be sent somewhere. A self-hosted worker doesn't upload final deliverables. The proposal is still wherever the agent wrote it, typically under the working directory on the theater's machine.

Searching `/mnt/session/outputs` won't help, since self-hosted sandboxes have no such directory. On Anthropic's cloud sandboxes, the session's system prompt tells the agent to copy final deliverables to that path, and on self-hosted environments the system prompt omits the instruction. To get a predictable location, the developer can give a directory's full path in the agent's own system prompt.